Boris Cherny, the creator of Claude Code, argued against ordering automation from the top during his Office Hours interview with DoorDash's Andy Fang. A leader who tells someone to go automate a workflow, he said, might pick the wrong workflow or the wrong person to automate it. Giving everyone the freedom to experiment produces surprises instead, as different people automate different things, some of which leaders might not even have known were bottlenecks.